The chart index in Task 4 (Chart Generation) of the initiating-coverage skill, found in the equity-research plugin of Anthropic's financial-services repository, splits chart numbers 01 to 35 into two groups. Required charts take numbers 01–18 and 28–34, which makes 25. Optional charts take numbers 19–27 and 35, which makes 10. A report with only the required set has 25 charts, and adding optional ones moves the total into the 26–35 range.